**TypeScript dev here, teammate is on Python. What are the option names for authorizing a Claude Managed Agents self-hosted worker in each?**

Start in the Console: "Generate environment key" produces an `sk-ant-oat01-...` value that covers one environment's work queue. That key goes in two places. The client takes it as `authToken` in TypeScript or `auth_token=` in Python, and `EnvironmentWorker` takes it as `environmentKey` or `environment_key=`. The client half in Python:

```python
import os
from anthropic import AsyncAnthropic

environment_key = os.environ["ANTHROPIC_ENVIRONMENT_KEY"]
client = AsyncAnthropic(auth_token=environment_key)
```

Pass the same variable to `EnvironmentWorker` too. Console-generated keys don't work on Claude Platform on AWS (use AWS IAM SigV4 or an AWS-Console-generated API key) or on Claude Models on Google Cloud (Anthropic managed), which uses Google Cloud credentials and a worker you write yourself.